**Tokens times standard rate should equal my Claude API bill, but the bill is higher. What might I be missing?**

One thing to check is price modifiers, request parameters billed at a premium over the standard rate. Search your request-building code for `speed`, `inference_geo`, or any other parameter that carries such a premium. Token counts alone don't reveal them, so a calculation based on the standard rate can come out low for requests that set one.

If you find any, take the rates from Anthropic's current Pricing page and redo the estimate for the affected requests. This check belongs in every cost profile, including ones where you already have accurate token totals.